Is there a second session API to learn before an Apple-platform app can talk to Claude? No. Tool calling, guided generation, streaming, and `respond(to:)` behave for Claude as they do for Apple's on-device model, all through `LanguageModelSession`. The reason is protocol conformance: the beta Swift package Claude for Foundation Models makes Claude satisfy the `LanguageModel` protocol of Apple's Foundation Models framework.